Which model should handle the next turn after your own code has retried a refused Claude API request elsewhere? The conversation stays with the model that answered. For instance, when a request declined by `claude-haiku-5-5` gets its answer from `claude-sonnet-5-5`, later turns go to `claude-sonnet-5-5`. To do that, the application saves the answering model alongside the conversation, and in the Python SDK it reads that model from `response.model`.